Several long genealogy-research jobs are still running on last quarter's setup at a family-history startup. The team wants to freeze that setup so nobody edits it, without interrupting the Claude agents in the middle of their work.

Archiving does this in Claude Managed Agents. An environment is the configuration, such as cloud networking settings, that a session (one run of an agent) references by ID. Once archived, the environment becomes read-only and existing sessions continue. The Anthropic Go SDK provides it as a beta call:

```go
_, err = client.Beta.Environments.Archive(ctx, environment.ID, anthropic.BetaEnvironmentArchiveParams{})
if err != nil {
    panic(err)
}
```

The environment ID is the positional argument, and `BetaEnvironmentArchiveParams` is passed empty. Deleting is not an option for the startup yet, because `client.Beta.Environments.Delete` works only when no sessions reference the environment.